**Writing an enum for `product_surface`: what belongs in it?**

For local sessions in the Claude Enterprise Compliance API (sessions on users' machines), the field is a string, or `null` when the product wasn't recorded. The values are:

- `cowork`, `claude_code`, `claude_science`
- `claude_in_chrome`, the built-in chat in the Claude in Chrome extension
- Claude for Microsoft 365: `office_agents/excel`, `office_agents/powerpoint`, `office_agents/word`, `office_agents/outlook`
- Claude add-ins for Google: `office_agents/google_docs`, `office_agents/google_sheets`, `office_agents/google_slides`
- `office_agents` alone, for either add-in family when the app wasn't recorded

Don't make the enum closed. New product surfaces ship over time, so pass unrecognized values through unchanged and ignore fields your handler doesn't expect.